A support lead at a hotel chain asks her developer whether the passes that let staff join guests on the booking site could last a full week. A colleague on the same call suggests five minutes instead.

Neither value fits the limits of the Zoom Cobrowse SDK. Customers and agents authenticate with JSON Web Tokens (JWTs), and each token's payload includes a required `exp` field, the token expiration timestamp in epoch form. The get-started guide in the Zoom plugin for Claude gives the bounds for `exp` as a minimum of 30 minutes and a maximum of 48 hours.

A week is past the 48-hour maximum, and five minutes is under the 30-minute minimum. The developer picks a lifetime inside that range and sets `exp` in the payload that the server signs, next to the required `iat` field, which records when the token was issued.